**Q: Fable and Mythos from a Swift app via Foundation Models: yes or no, and which versions?**

Yes to both. Claude for Foundation Models, the Swift package that plugs Claude into Apple's Foundation Models framework, supports seven models across those two families. The Fable IDs are `claude-fable-5-2`, `claude-fable-5-1` and `claude-fable-5`. The Mythos IDs are `claude-mythos-5-2`, `claude-mythos-5-1`, `claude-mythos-5` and `claude-mythos-preview`. The package is in beta on the Claude API. You select a model by passing a `ClaudeModel` value as `name:`, and Xcode shows the constants compiled into your release. For an ID that's missing there, construct a `ClaudeModel` with explicit capabilities.